**Q: What counts as "production-ready" for an agent?**

Alexander Bricken's article "Don't let infrastructure slow down your agent build," published by Anthropic on December 14, 2026, sets three conditions. An agent is production-ready when it:

1. reaches systems through one governed route,
2. records a transcript of every run, and
3. has quality eval results on realistic business data.

In the stack the article describes, an MCP gateway provides the governed route, an observability platform keeps the transcripts, and an evaluation harness produces the eval results by running every task through the agent, grading the results and reporting a score.